An explicit `yes` from the user is required before any file is renamed to switch off a community legal skill. Claude is instructed to display the paths first and to get that confirmation ahead of the rename. The requirement is the third of three safety rules in the `disable` skill, which ships in the legal-builder-hub plugin of the claude-for-legal repository that Anthropic publishes on GitHub.